An MCP server or gateway may want to know who started the session behind a tool call, in addition to which agent made it. With single sign-on in self-hosted Claude Managed Agents, the signed token for a tool call can carry that information. It identifies the session's creator without implying their approval, as the model picks every call. The claims that hold it are `actor_sub` and `actor_iss`.